Context editing is Claude Platform's approach for trimming a conversation that is still in progress. It takes `tool_result` blocks, which hold the output of earlier tool calls, out of the history after they have served their purpose, and the conversation doesn't need to be restarted. Long conversations and long agent loops are where it fits, specifically once the early results have stopped being relevant.